# Optional and conditional hosts on a Claude Code allowlist

A network administrator preparing a firewall for the Claude Code CLI will find that several hosts matter only under certain conditions. Four of them are described here.

Two are Datadog intake hosts, and both carry nothing except optional operational telemetry. `http-intake.logs.us5.datadoghq.com` receives telemetry events. `browser-intake-us5-datadoghq.com` receives operational error reports, and those reports go out only when two conditions hold together: the CLI is using the Anthropic API directly, and a server-side rollout gate has enabled them. Either `DISABLE_ERROR_REPORTING` or `DISABLE_TELEMETRY` stops the error reports. One broader variable, `CLAUDE_CODE_DISABLE_NONESSENTIAL_TRAFFIC`, shuts off traffic to both Datadog hosts at once. A session running on a third-party provider sends nothing to either host, and that stays true when a platform sets `CLAUDE_CODE_PROVIDER_MANAGED_BY_HOST` and telemetry metrics are on by default.

The third host, `formulae.brew.sh`, depends on how Claude Code was installed. Homebrew installs contact it to check for newer versions. Machines that got Claude Code by any other method never make a request to it, so a fleet without Homebrew installs can omit it.

The fourth is `code.claude.com`, where Claude Code looks up its own documentation. Two kinds of request go there: lookups by the built-in claude-code-guide agent, and pre-approved requests from the WebFetch tool. An administrator who blocks this host loses those documentation lookups and nothing else.